**We prototyped with the `ant` CLI as our self-hosted worker for Claude Managed Agents. Next sprint adds custom tools. Can we keep it?**

You'll need to switch. The `ant` CLI worker doesn't support custom tools, while the SDK workers in Python, TypeScript, and Go all do. Pick whichever of those three languages suits your team and run its worker in place of the CLI.

The move costs you none of the capabilities you may already rely on. Always-on polling, one sandbox per session, and memory stores are supported by the SDK workers as well as by the CLI worker. Self-hosted workers are a beta feature of Managed Agents, available on the Claude API and Claude Platform on AWS under the beta header `managed-agents-2026-04-01`.